**Organization settings > Claude Ship: controlling the organization policy**

**Organization settings > Claude Ship** (claude.ai/admin-settings/claude-ship) is where the Claude Approvals organization policy, the shared policy file that applies approval rules across a GitHub organization, is turned off or moved. Go there with an Owner role or the Claude Ship Admin permission and click **Edit** on the GitHub organization's row. From that point you can turn off **Organization policy**. Picking another **Config repository**, the repository that holds the shared policy, is done by an Owner.